**Acting on each finished content block in a Ruby stream**

To work with a content block once it is whole, rather than with its deltas, wait for the event that marks its accumulation as finished and read `event.content_block`. In the Anthropic Ruby SDK, this event on a `MessageStream` is `Anthropic::Streaming::ContentBlockStopEvent`. Under the `resumption-2026-10-08` beta with `resumption` enabled in `client.beta.messages.stream`, the block may instead have been cut off, which `event.incomplete` reports as `true`.

```ruby
# stream comes from client.messages.stream
stream.each do |event|
  puts(event.content_block) if event.is_a?(Anthropic::Streaming::ContentBlockStopEvent)
end
```